`claude-mythos-5-2` and `claude-fable-5-2` (Claude Mythos 5.2 and Claude Fable 5.2) have the widest reach as advisors in the Claude API's beta advisor tool. An advisor gives strategic guidance to the executor, the model doing the task, and these two are valid for every executor with a listed set of compatible advisors, from Claude Haiku 4.5 up to the 5.2 models. For a Fable 5.2 or Mythos 5.2 executor they are also the only choices; any other advisor returns `400 invalid_request_error`.